**Q: I'm new to this. I started the product-legal setup from inside a project folder and got a warning about the plugin being "project-scoped". What's going on?**

That is the install scope check in the `cold-start-interview` skill of the `product-legal` plugin (anthropics/claude-for-legal). If the working directory is inside a project instead of your home directory, Claude is told to warn you once that the plugin may be project-scoped, which means it can only read files in that directory.

Claude then asks you to choose before proceeding. You can continue with project scope and move your files into the folder, or pause and reinstall user-scoped as QUICKSTART.md describes, so it can read documents in places like Downloads, Documents or Dropbox. When the working directory is your home directory, the check is skipped silently.